**The `succeeded` result type and its three alternatives**

`succeeded` is the result type the Claude Message Batches API assigns to a request that completed successfully, and such a result carries the message that was generated. It is one of four possible types. After a Message Batch has ended processing, every Messages request in it has a result typed as `succeeded`, `errored`, `canceled` or `expired`. An `errored` request produced no message, while `canceled` and `expired` requests were never sent to the model.